While building a trivia game for software engineers, a developer drafts a question: which endpoint carries the data-handling eligibility for the mode where Claude chooses by itself how long to reason? He has four answer options and needs to mark exactly one as correct.

That mode is adaptive thinking, where no token budget is set and Claude decides per request whether to think. Its data-handling entry on Claude Platform lists a single applicable endpoint, `/v1/messages`, so that is the right answer. No other endpoint appears in the entry.

For the explanation shown after players respond, he can add what the eligibility covers. Adaptive thinking on `/v1/messages` is eligible for HIPAA, and it is eligible for zero data retention, where restrictions apply to Covered Models.